When a benchmark row says a model ran at its default effort, the reader has to check which level that means. Effort is the Claude Platform lever that trades cost for intelligence on a request. In the runs on Anthropic's internal agentic-coding benchmark, `high` was the default for Claude Sonnet 5.5, for Claude Fable 5.1 and, on the Messages API, for Claude Fable 5.2. The one that starts a level lower, at `medium`, is Claude Opus 5.5.